`Anthropic-Beta: managed-agents-2026-04-01` is the beta header that the `ant` CLI, the command-line tool for the Claude API, attaches when it runs `ant beta:agents list`. The user passes no flag for it. Commands under the `beta:` prefix send the appropriate `anthropic-beta` header for their resource automatically, and the `--debug` flag makes this visible:

```bash
ant --debug beta:agents list
```

```text
Anthropic-Beta: managed-agents-2026-04-01
```